Signing up attendees for an event, taking in details from new clients, gathering feedback through a survey and accepting applications all involve asking people to complete a form. Each of these can be handled with a professional fillable PDF that respondents complete in their PDF reader. Claude can design interactive PDF forms for all four uses, built to the user's exact requirements.